At a subtitling agency, a main agent delegates Portuguese proofreading to a helper agent each night. Someone archived the helper while cleaning up, and the whole nightly job stopped, not just the Portuguese part.

The job is a scheduled deployment in Claude Managed Agents (beta header `managed-agents-2026-04-01`), and the helper is a subagent of its agent. When a subagent is archived, the next trigger records a failed run with `agent_archived_error` and pauses the deployment. Recovery takes three steps, in this order:

1. Update the main agent, removing or replacing the archived subagent.
2. Update the deployment, passing the same agent ID in `agent`. A deployment keeps its agent version even when the agent changes, and this update moves it to the latest version.
3. Unpause with the Python SDK call `client.beta.deployments.unpause(deployment.id)`.

Without step 2, the deployment stays on the version that references the archived subagent. Nights missed while paused are not backfilled.